Matching claims is only part of a federation rule for a SPIFFE workload on the Claude API. A typical rule also has a `name`, refers to the federation issuer (`issuer_id`, `fdis_...`), points at a service account (`target`, written `{"type": "service_account", "service_account_id": "svac_..."}`), and sets a workspace (`workspace_id`, `wrkspc_...`) and scope (`oauth_scope`, such as `workspace:developer`). How long the issued Anthropic access token lasts, 600 seconds for instance, is separate from the JWT-SVID identity token's lifetime, and the SDK renews that access token automatically. The field for it is `token_lifetime_seconds`.